Behind a grain cooperative's member portal runs a cleanup script with dozens of find-and-replace rules. Claude summarizes each crop supply contract, and the script then patches the wording to match what the cooperative's counsel expects. Every harvest season the developer adds more rules.

Fine-tuning is an advanced technique that goes after the summaries at their origin. Instead of editing output afterward, the developer retrains Claude on a custom dataset curated for this kind of legal work. Retraining adjusts the model's weights and parameters, which helps it adapt to the requirements of the specific legal domain, here agricultural supply contracts, and summarize documents according to the cooperative's own standards.

The dataset consists of contracts whose summaries were inadequate, each with a corrected summary. Fine-tuning Claude is currently available only through Amazon Bedrock, so the developer should confirm that this platform suits the project before starting.